**An agent that tracks its own progress**

Gareth's warehouse-software team built a Claude Agent SDK agent whose host application already tracks progress, watches files and tells Claude which capabilities exist. He wants Claude Code to stop adding its own versions of those messages.

Setting `CLAUDE_CODE_DISABLE_ATTACHMENTS=1` through the `env` option turns off three things: task list nudges (prompts to update the task list), file-changed notes (notes that a file Claude edited earlier has changed on disk) and the skill list. In TypeScript, `env` replaces the inherited environment, so he spreads `process.env` into it:

```typescript
env: { ...process.env, CLAUDE_CODE_DISABLE_ATTACHMENTS: "1" }
```

There is a side effect to plan for. Claude Code also sends `@` file mentions as plain text instead of expanding them into file content. Two things are unaffected and still arrive: the list of available subagents and background task notifications.